A tech lead is about to brief his team on a Zoom integration. He needs the overall shape of the system and the next steps first; API detail can follow once the team agrees on a direction.

That order matches two operating rules in the `start` skill of the partner-built Zoom plugin for Claude, from anthropics/knowledge-work-plugins. One rule says, "Keep the first response architectural and actionable, then go deep." Another says to pull in deeper references only when they directly help the current decision or implementation. The references are the plugin's Zoom topic materials, such as `webhooks` or `rest-api`. When he runs `/start`, Claude is told to open with architecture he can act on, and to bring in something like `webhooks` only if it directly helps the choice or code in front of him.